Priya maintains an open-source charting library on GitHub. New issues arrive faster than she can read them, and most sit unsorted for days. She wants each one categorized and prioritized as soon as it is filed.

Claude Code Action, the GitHub action in anthropics/claude-code-action that runs Claude Code on pull requests and issues, has a recipe for this. Its solutions guide (docs/solutions.md) calls it Issue Auto-Triage and Labeling. The workflow fires on the `issues` event with `types: [opened]`, so it runs when an issue is created. The job's permissions are `issues: write` and `id-token: write`, and the step uses `anthropics/claude-code-action@v1`:

```yaml
name: Issue Triage
on:
  issues:
    types: [opened]

jobs:
  triage:
    runs-on: ubuntu-latest
    permissions:
      issues: write
      id-token: write
    steps:
      - uses: actions/checkout@v4
      - uses: anthropics/claude-code-action@v1
```

The full example adds an API key, a prompt and allowed tools. The expected output is automatically labeled and categorized issues.